**Q: Which environment variable carries the setup token into the setup container? Docker Compose, MCP tunnel, Claude Enterprise.**

`API_TOKEN`. When setup needs a token, or you got a new setup token, run this in the deployment directory on the first host and paste the token at the prompt:

```bash
(
  printf 'Setup token: '; read -rs API_TOKEN; echo
  export API_TOKEN
  docker compose run --rm -T -e API_TOKEN setup </dev/null
)
```

Setup writes its certificate authority (CA) and the proxy's server certificate to `data/`, and it keeps a CA that it finds there. The log ends with `init completed successfully`. Don't run it on an added host, where it can add a second CA to the tunnel and replace that host's certificate. Research preview tunnels need release 3.0.0 or later.